**The 80% check for prompt caching**

Prompt caching has a practical health check: the share of a Claude agent loop's input that is read from the cache. Under about 80%, something is likely breaking the cache and is worth finding. For comparison, Anthropic's directional figures from a full day of real traffic put the median loop at 84%, with the top 10% of loops, coding or not, at 94% or more. Far into a task, a well-built loop pays full price on less than 1% of its input.